**Why saving may not accept a Claude Code diff in VS Code**

A click or some typing in the right-hand, proposed side is required before a save counts as acceptance; otherwise a notification reports the refused save, as it does for a close with Save that applies nothing. Keyboard focus stays where it was when a terminal session opens a diff, and the reply is given through Accept or the terminal. These rules for proposed diffs date from the VS Code extension in Claude Code 2.1.331.